**Can Claude still differentiate a science lesson when the Learning Commons Knowledge Graph isn't hooked up? I believe it carries on but adds a note.**

That belief is correct. The `k12-lesson-differentiation` skill in anthropics/k12-teacher-skills gives Claude two paths for grounding a science lesson in standards. Without the Knowledge Graph connected, Claude proceeds from best knowledge and adds the disclaimer footer to the teacher plan.

When the Knowledge Graph is connected, Claude is told to use the Science section of `references/learning-commons-kg.md`. If the state is known from Step 0 of the skill, Claude also passes the relevant jurisdiction in the Knowledge Graph call. The Learning Commons Knowledge Graph connector gives Claude access to academic standards across all 50 states.